**Q: Once our agent is in production, the eval test set is basically finished, isn't it?**

No. Anthropic's Notes from the Field article "Don't let infrastructure slow down your agent build," written by Alexander Bricken and dated December 14, 2026, treats production as a continuing source of test cases. It recommends sampling the agent's production runs and turning any new failures you find into test cases. Those failures give you fresh samples, so the test set keeps growing after launch. The article makes this point alongside its advice on the evaluation harness, the tool that runs test cases against the agent and scores the results. That harness can be reused after launch as a regression test whenever the model, the prompt or a tool changes.